Several PagerDuty incidents can be changed in one request by sending an array whose items each carry an `id` and the type `incident_reference`, shown here in shorthand:

```
{"incidents":[{"id","type":"incident_reference","status",...},...]}
```

That bulk body goes to `PUT /incidents`. To acknowledge or resolve just one incident, or to change its `urgency`, `escalation_level`, `assignments`, `priority`, `title` or `resolution`, the pagerduty-api skill in Anthropic's claude-tag-plugins repository gives a single `incident` object of type `incident_reference`, with `status` set to `acknowledged` or `resolved`, sent with the required `From:` header to `PUT /incidents/{id}`.